**`PermissionResult` in the TypeScript Agent SDK**

`PermissionResult` is the type that carries the outcome of a permission check in the TypeScript Agent SDK (`@anthropic-ai/claude-agent-sdk`). It is normally the value returned by `canUseTool`, the custom callback that replaces the interactive permission prompt. The type is a union of two object shapes, told apart by the `behavior` field: `"allow"` in one and `"deny"` in the other.

```typescript
canUseTool: async (toolName, input) => {
  if (toolName === "mcp__records__delete_record") {
    return { behavior: "deny", message: "Deleting records is not permitted." };
  }
  return { behavior: "allow", updatedInput: input };
}
```